**Q: To check that a Zoom webhook is genuine, I just HMAC the request body and compare the hex to the header, right?**

Not quite; hashing the body alone leaves out the timestamp and the prefixes. The RTMS (Real-Time Media Streams) bot example in the Zoom plugin, a partner-built Claude plugin in anthropics/knowledge-work-plugins, signs a message made of `v0`, the request timestamp and the JSON-stringified body. It takes an HMAC-SHA256 hex digest with the webhook secret token, puts `v0=` in front, and compares the result with the received signature using `crypto.timingSafeEqual`:

```javascript
function verifyWebhookSignature(body, signature, timestamp) {
    const message = `v0:${timestamp}:${JSON.stringify(body)}`;
    const hmac = crypto.createHmac('sha256', WEBHOOK_SECRET_TOKEN);
    const computed = 'v0=' + hmac.update(message).digest('hex');
    return crypto.timingSafeEqual(
        Buffer.from(signature),
        Buffer.from(computed)
    );
}
```